When an alert fires on a developer's laptop at a game studio, the security engineer can see what the coding agent did on the machine, but he has to guess what was being discussed in Claude chats around the same time. Evoke Security closes this gap. It provides runtime threat detection and response for AI agents, covering Claude Code and Cowork, and its Claude Compliance API integration extends that coverage to the Claude Enterprise conversation layer. Chats, files, projects, and activity events are joined with endpoint telemetry, meaning data from the devices, inside Evoke's detection and response platform.

Setup starts with the studio's Primary Owner, the only person who can enable the Compliance API (Organization settings > API). After that, an access key is created, and the engineer follows the Evoke Security setup guide to connect the Claude Enterprise organization.